**I just added mail settings to our self-hosted Managed Agents server. Will risk detection now send the backlog of sessions it flagged earlier? And will it keep nagging about ones I dismissed?**

There's no backlog email. If a daily check found a session while the server had no `mail` settings, risk detection never emails about it, even once mail is configured.

Dismissed sessions stay quiet too, with one exception. You get an email about a session that you dismissed only if a later review flags it again.

Otherwise, the usual rule holds: an email about flagged sessions follows a daily check that finds new high-risk ones.